**Inspecting page boundaries while listing Claude API results in Python**

A `for` loop over a list call delivers items without showing where one page stops and the next starts. Code that has to see those boundaries, for instance to log the cursor before fetching more, can hold on to the page that the Anthropic Python SDK returns.

```python
first_page = await client.messages.batches.list(limit=20)

print(len(first_page.data), first_page.last_id)
if first_page.has_next_page():
    print(first_page.next_page_info())
```

The items are in `.data` and the next page cursor is in `.last_id`. Checking for, describing and fetching the following page belong to `.has_next_page()`, `.next_page_info()` and `.get_next_page()`. Synchronous code drops `await`.